**Parallel agents with one shared memory store on a single server**

*We have one large machine and three Claude Managed Agents sessions that all need our team-notes memory store. Do we have to buy more machines to run them concurrently?*

One machine is enough. The limit in self-hosted sandboxes (beta) applies per filesystem. A memory store is mounted at its own path under `/mnt/memory/`, and every session that attaches it needs that same path, so two sessions can't mount it on one filesystem at the same time.

Give each session a filesystem of its own and they can run side by side. The sandbox-per-session pattern, in which every session gets its own sandbox, provides that separation automatically, and a single host can run many of those sandboxes.